Every Sunday night a restaurant manager leaves the back-office computer switched on, with sleep disabled, so that Claude can prepare her Monday summary before she arrives. She can stop doing that. Scheduled tasks in Claude Cowork, the feature for recurring work, run in the cloud on Anthropic's servers. They run with no device online and don't need the computer to be awake.

Cowork is on paid plans, and scheduled tasks are available on desktop, web, and mobile. On Pro, Max, and Ultra plans, scheduled tasks created on a computer moved to the cloud automatically with the October 6, 2026 change. One exception could still keep her machine on: a cloud session reaches files in folders she connected on that computer only while the Claude Desktop app is open there.